# Decision guide: which supervisor slows its restarts of a Claude Code self-hosted runner?

Runners in a Claude Code self-hosted environment (public beta on Team and Enterprise plans) serve cloud sessions from your own network, and a supervisor restarts them when they exit. When a runner keeps exiting right after it starts, the supervisor should wait longer before each restart. Some supervisors do this for you, and others need your attention.

| Supervisor | Wait between restarts | What is left for you |
|---|---|---|
| Kubernetes Deployment | The kubelet lengthens it on each restart by default, up to a ceiling | Read output before trusting `CrashLoopBackOff` |
| Docker or Docker Compose, `restart: always` | Docker lengthens it for a container that keeps exiting, up to a ceiling | Watch the restart count |
| systemd unit, `Restart=always` | The same `RestartSec` every time, by default | Pick the value, alert on the restart count |
| Shell loop or custom supervisor | Whatever you write | Implement the growing wait |

**Kubernetes.** A runner that drains often can show `CrashLoopBackOff`, so the status alone doesn't prove that the runner can't start.

**Docker.** Run `docker inspect --format '{{.RestartCount}}' <container>` with the container's name. A climbing number shows that Docker keeps restarting the runner.

**systemd.** One `RestartSec` value applies after a failed start and after a normal exit, so it has to suit both. systemd also stops restarting a unit that reaches its start rate limit, which is five starts in 10 seconds by default. Start the unit again after the limit's interval has passed or after running `systemctl reset-failed`.

**Your own loop.** Start with a five-second wait. After each run that ended within a minute, double the wait for the next restart, with five minutes as the maximum. A run that lasted a minute or more resets the wait to five seconds.